**Before I build on one of Anthropic's Claude Quickstarts projects, I want to confirm the licensing. My understanding is that it's MIT. Is that right?**

That is correct. The anthropics/claude-quickstarts repository on GitHub, known as Claude Quickstarts, is licensed under the MIT License. Its README puts it this way: "This project is licensed under the MIT License", and it directs readers to the file named `LICENSE` in the repository for the details. That `LICENSE` file is the place to check the terms before building on one of the quickstart projects, which are meant as foundations that developers customize for their own applications using the Claude API.